**Does InHeat Control for Claude let me change controller settings from a chat, or am I misreading it?**

You are misreading it: the InHeat Control plugin is read-only. Listed on the Claude marketplace at claude.com, it lets you ask Claude questions about the buildings, apartments and controllers that you manage in InHeat Admin. You can look things up and get answers about them, but the plugin does not make changes. The listing also sets a limit on who it is for: it is intended for InHeat customers in the European Union. If you are such a customer and want to query your InHeat Admin buildings, apartments or controllers by asking Claude, that is the use the plugin covers.